**Worked example: Claude Code on a Mac reached over SSH**

Priya connects to a Mac over SSH and starts Claude Code. No browser appears for the OAuth login, a failure also seen in WSL2 and containers. She presses `c` to copy the separate login URL shown above the paste prompt, opens it in her laptop's browser and signs in. The page shows a code, which she enters at the prompt beginning `Paste code here`.

Claude Code on macOS normally writes credentials to the login Keychain, but hers is locked in this SSH session, so the login lands in the plaintext `~/.claude/.credentials.json`. A Keychain password out of sync with the account password can have the same effect. Had she used a Console login that creates an API key, it would have failed until the Keychain became writable.

In the same shell she runs `claude doctor` and finds a warning starting `macOS Keychain is not writable`. Its fix does not say `Unlocking the Keychain won't help`. That wording would have meant following the stated fix, and restarting outside the sandbox if her shell were sandboxed. So she unlocks:

```bash
security unlock-keychain ~/Library/Keychains/login.keychain-db
```

After she gives the Keychain password, a second `claude doctor` report omits the warning. If it had stayed, her next move was Keychain Access: select `login`, then **Edit > Change Password for Keychain "login"**, to resync it with her account password.

Finally she runs `/logout`, then `claude`, and signs in, which puts the login in the encrypted Keychain. Because the logout cleared her saved MCP server logins and plugin secrets from both storage places, she re-authorizes the servers and re-enters the secrets.